**Q: Our organization processes PHI, and the Verification Portal isn't proposing any alternative for EFS. Push on?**

Stop there and ask your Anthropic account team. Enterprise Frontier Safeguards (EFS) isn't given to an organization that processes protected health information (PHI). During setup for offering EFS to customers on Claude Platform, the portal may create or link another organization for customer use. In that case the path is clear: carry out all remaining steps, such as checking access and connecting your bucket, in that other organization and not in the one you started from. Your situation, PHI with no other organization on offer, is the one that needs the account team's help.